A support desk lead wants a lookup box where agents type part of a customer's name and see matches from Salesforce, and she would rather not build search strings by hand. The Salesforce API reference in the salesforce-api skill of Anthropic's claude-tag-plugins repository lists four search endpoints, all under `/services/data/vXX.0/`.

For typeahead-style suggestions while the agent types, she can call `GET /search/suggestions` with `q` and `sobject`. For full results, `GET /parameterizedSearch` is the simpler form. It takes `q` (the keyword), a repeatable `sobject`, `{Object}.fields`, `{Object}.where`, `{Object}.limit`, `in` (`ALL`, `NAME`, `EMAIL`, `PHONE` or `SIDEBAR`), `overallLimit` and `defaultLimit`. `GET /search/scopeOrder` returns the user's pinned or frequently used objects, which make useful defaults for search scope. If she later needs raw SOSL, Salesforce's search language, `GET /search` accepts it in the `q` parameter.